**Q: Are any MCP server names off limits in the TypeScript Agent SDK?**

Five names became reserved in version 0.3.299 of the TypeScript Claude Agent SDK:

- `__proto__`
- `__defineGetter__`
- `__defineSetter__`
- `__lookupGetter__`
- `__lookupSetter__`

That release changed `initialize`, `mcp_set_servers` and `claim_session` to refuse an MCP server name from this list. All three refuse the same five names. If one of your MCP servers uses such a name, rename it before moving to 0.3.299. If your application lets people choose their own server names, check the input against these five so the refusal doesn't surprise them.